# Worked Example: A Hostile Server Meets the MCP Inspector

A developer on a cloud virtual machine connects the MCP Inspector (v2) to an unknown HTTP MCP server. Testing unvetted servers is the Inspector's purpose, so it assumes hostility and escapes, sandboxes or bounds what arrives.

**Attempt 1: steer OAuth.** The server names a token-exchange URL at an address inside `169.254.0.0/16`. Servers supply the URLs for OAuth discovery, registration, token exchange and revocation, so the Inspector's Node clients and web backend pass this traffic through a destination guard, which refuses the address. The metadata services `100.100.100.200` and `192.0.0.192` fail as well, as do IPv4-mapped and NAT64 IPv6 forms of these addresses, `fe80::/10`, `fd00:ec2::254`, and any scheme besides `http` or `https`. A loopback, RFC 1918 private or CGNAT address would have been allowed, because local and LAN servers are legitimate targets.

**Attempt 2: control the terminal.** A tool description embeds escape sequences. The developer views it in the CLI, where the control characters appear as visible escapes. The TUI and mcpdo do the same, for names, results, resources and error messages too.

**Attempt 3: leave the sandbox.** The server's MCP App runs in a frame governed by a policy built from its approved CSP (Content Security Policy) grants. The app begins navigating away from the document the host loaded. The Inspector closes the relay, removes the frame and explains why.

**Attempt 4: call a hidden tool.** In a later session, the app sends `tools/call` for a tool whose `_meta.ui.visibility` excludes `"app"`. The Inspector refuses with JSON-RPC error `-32602` before the request reaches the server. A call to a tool that the server does not list gets the same error.